**Q: My script for reading flagged messages from the Safety Cases API worked last week on Claude Platform. Today it returns 401 and I haven't touched the code. What changed?**

A 401 on a message read (a request to read a flagged message) tells you that the credential is invalid, expired, or revoked, so get a new one. On Claude Platform, the credential in question is an access token for flagged messages. After you obtain a fresh token, look at your environment as well. If `ANTHROPIC_AUTH_TOKEN` still contains an old token, unset it:

```bash
unset ANTHROPIC_AUTH_TOKEN
```

The meaning of the 401 and the need for a new credential hold on the other platforms too.